Laptops at an architecture practice keep filling up with old Claude conversations and their files, and Farah in IT has been asking staff to clear them by hand.

Organization-set session retention automates the cleanup. Claude Desktop v1.52386.0 (2026-09-10) added it for third-party (3P) deployments through three settings: `chatSessionRetentionDays`, `coworkSessionRetentionDays`, and `codeSessionRetentionDays`. Each deletes that surface's idle sessions from the device, along with their files, after the set number of days without activity. Values run from 1 to 3650, and an unset key deletes nothing. Farah could set `coworkSessionRetentionDays` to 90 and leave Chat and Code untouched. Projects, Spaces, and memory stay, and a Code session's uncommitted work stays on disk. A fourth setting, `sessionRetentionHold`, acts as a legal hold: it suspends all automatic deletion for the users it is set for.